**On Max. Do I need `channelsEnabled` somewhere before using Claude Code channels?**

No. On Pro, Max, and Ultra plans, channels are available without that setting. `channelsEnabled` is a managed setting that admins use to control availability on claude.ai Team and Enterprise plans and in Console organizations that deploy managed settings.

What you still need is the per-session opt-in. A channel is an MCP server, installed as a plugin, that pushes events into your running session, and it runs only when you start Claude Code with `--channels`:

```bash
claude --channels plugin:fakechat@claude-plugins-official
```

Keep in mind that channels are a research preview feature, and the flag syntax may change.